**Asking Claude Code one question and exiting**

Some jobs need a single query rather than a conversation, such as getting a log file explained from the shell. Claude Code handles this with a mode that queries via the SDK and quits afterward, selected by the `-p` flag. File contents can be fed to it through a pipe:

```bash
cat logs.txt | claude -p "explain"
```

Piped input is optional. A query on its own works too, as `claude -p "explain this function"` shows.